Looking up languages, glossaries, style rules, and custom instructions from Claude is the subject of several tools in one marketplace translation plugin. Source and target languages are covered by `get-source-languages` and `get-target-languages`. Style rules and custom instructions correspond to `list-style-rules`, `get-style-rule`, and `get-custom-instruction`, while glossaries have `list-glossaries`, `get-glossary-info`, and `get-glossary-dictionary-entries`. The plugin that provides them is DeepL for Claude.